Hiding a finished dream (a memory-reorganizing job in the research-preview Dreams API) from a shell needs no JSON payload. The dream's ID goes in the URL on `api.anthropic.com`, the API key goes in a Bearer `Authorization` header, and the body stays empty.

```bash
curl https://api.anthropic.com/v1/dreams/$DREAM_ID/archive \
    -X POST \
    -H 'Content-Length: 0' \
    -H 'anthropic-version: 2026-10-21' \
    -H 'anthropic-beta: dreaming-2026-04-21' \
    -H "Authorization: Bearer $ANTHROPIC_API_KEY"
```

This irreversible request is the Claude API's Archive a Dream endpoint.